# Support desk notes: Claude Code users report 429 and 403 errors

These notes are for administrators who field Claude API error reports from engineers using Claude Code or the Claude Agent SDK.

**"I get a 429, but I've barely used it today."** Status 429 `rate_limit_error` applies to the organization, and it has several possible causes:

- The organization has hit a rate limit.
- Its usage tier's monthly spend cap has been reached.
- A spend limit on the Claude Code workspace has been reached.
- Usage climbed sharply enough to trip ramp limits, which can happen while the organization is still under its rate limits.

The third cause surprises administrators who know the general rule. When usage reaches a spend limit that you set on an organization or a workspace, the API answers with a 400. The Claude Code workspace is the exception, and its limits can produce a 429 instead.

**"I waited and it still fails."** Consider the tier's monthly cap. That kind of 429 comes without a `retry-after` header, the header that says how long to wait, and requests go on failing until access resumes. Any script that has to separate the cap from an ordinary rate limit should check the error code.

**"My old conversation gives a 403."** A 403 `permission_error` normally says that the API key isn't permitted to use the specified resource, and the place to look is the organization's access and workspace settings in the Claude Console. In Claude Code and the Claude Agent SDK there is a second cause: continuing a conversation from another organization. Ask which organization the conversation came from before changing any settings.